Two colleagues at a newspaper disagree. The security lead wants a withdrawn signing key to stop working quickly, while the operations lead wants agents to keep working when the token signer is unreachable.

They are arguing over one setting in the Claude Tag Custom Gateway sample (anthropics/claude-tag-wif-gateway-sample on GitHub). The key age limit, `MAX_KEY_AGE_SECONDS` in `gateway/constants.py`, sets how long an issuer's keys are trusted after the last successful fetch. The sample uses one hour, after which that issuer's tokens get 503 until a fetch succeeds.

Changing it is a trade-off. A shorter limit cuts how long a withdrawn key stays accepted while the issuer cannot be reached. A longer limit keeps the gateway answering through a longer outage. The README tells adopters to set it to suit their own risk before production.